**`external_key_id` on a workspace update**

`external_key_id` is the parameter of `client.organization.workspaces.update` that attaches a customer-managed encryption key (CMEK) to a Claude Platform workspace. This Python SDK call to the Admin API takes the workspace ID, which starts with `wrkspc_`, and the external key ID. The response reports the attached key's ID in a field of the same name. Attachment can't be undone.

```python
client = anthropic.Anthropic()

workspace = client.organization.workspaces.update(
    "<workspace-id>", external_key_id="ekey_<id>"
)
print(f"external_key_id: {workspace.external_key_id}")
```